**Decision guide: where does a weak spot go in Brand Voice guidelines?**

When Tribe AI's Brand Voice plugin for Claude Cowork generates brand voice guidelines, the evidence may be uneven. The plugin's guideline template, found in Anthropic's knowledge-work-plugins repository, offers different homes for different kinds of weakness.

**Is transcript data unavailable?** Leave out "Language That Works" and "Language to Avoid". If documents are all there is, record that fact in the generation metadata.

**Is the support strong in some areas and thin in others?** Show it in the "Confidence Scores" table. Voice Attributes, Messaging Framework, Tone Matrix, Terminology and Language Patterns are each rated High, Medium or Low, with columns for the basis of the rating and the number of sources.

**Is something ambiguous enough to need a team decision?** File it under "Open Questions for Team Discussion", and choose the tier by its effect:

- If it blocks guideline completion, it is High Priority.
- If answering it improves quality, it is Medium Priority.
- If an answer would simply be nice to have, it is Low Priority.

**Is material missing?** Add a checkbox item to "Data Gaps & Recommendations", naming the gap and the specific action recommended to fill it.

**Does the tone matrix cover enough ground?** This matrix describes how tone flexes across contexts, and the template's usage notes set its minimum coverage at three: cold outreach, proposals and social media. The sample matrix goes further, with rows such as discovery calls, follow-up email, customer success and internal comms.